**Unlisted access counts toward some Claude Tag Bundle limits**

An update that adds a repository can exceed a limit even when the lists you read look small enough. Reads omit some access, for example to a disconnected GitHub organization, and that access still counts toward the cap of 32 organizations and accounts and both 5,000-repository caps (write and read-only). The 1,000-entry list cap is the exception, and a wildcard `owner/*` entry uses just one of its slots. These counting rules decide when the beta Claude Tag API (Claude Enterprise only) returns `repository_limit_exceeded`.